**Entering plan mode straight from the prompt**

Getting into plan mode became easier in two ways with Claude Code 2.1.0 on January 7, 2026. First, entering the mode no longer needed approval, because its permission prompt was removed. Second, a user could switch the mode on directly from the prompt by typing a new command shortcut, `/plan`.

```
/plan
```